"`tool_use` ids were found without `tool_result` blocks immediately after" is a 400 error from the Claude Messages API. It means that a call in one of Claude's responses has no result in the message right after it, or has other content ahead of its result. To fix it, answer every call of that response in the next message, before any other content. With async tools, a wait call (a call to the tool named `wait`) needs an answer too, and it can be the unanswered call.